**Troubleshooting a policy review: the EFS verify role looks broader than its job**

**Symptom.** A reviewer reading the Amazon S3 Terraform file for a customer-held Enterprise Frontier Safeguards (EFS) bucket on Claude Platform finds delete, inventory, tagging and key permissions in `anthropic-verify`, the policy of the role for "Test setup" and later checks.

**Identify the role.** Its ARN is the `VerifyRoleArn` output, one of seven role outputs. The others are `IngestRoleArn`, `ReadRoleArn`, `MaintenanceRoleArn`, `MediaErasureRoleArn`, `TranscriptsRoleArn` and `ReviewRoleArn`. The `BucketName` and `KeyArn` outputs give the bucket and its encrypting KMS key, `BucketRegion` gives the region they share, and `TemplateVersion` tells which version of the file is in use.

**Delete permissions.** These belong to `ProbeUnderVerifyPrefix`, which lets the role put, get and delete objects and get or delete their versions. The resources are `verify/*` and `safeguards-data/verify/*` only. `ListVerifyVersions` is limited to the same prefixes, and `ReadBucketConfiguration` lets the role read how the bucket is configured.

**Inventory, tagging and key permissions.** Anthropic made none of these five calls at the time the file was written. They are granted ahead of time so that later use needs no update. One example:

```hcl
{
  Sid      = "DescribeBucketKey"
  Effect   = "Allow"
  Action   = "kms:DescribeKey"
  Resource = aws_kms_key.retention.arn
}
```

Two of the remaining four are `s3:GetBucketTagging` and `s3:GetIntelligentTieringConfiguration`. The other two concern `inventory/` and `safeguards-data/inventory/`: `ListInventoryReports` allows `s3:ListBucket` on them, and `ReadInventoryManifests` allows `s3:GetObject` on their `manifest.json` and `manifest.checksum` files.